Tool use fits, on Claude Platform, when a task requires something the model can't do from text alone. Calling into existing systems is one case that meets this test. Databases, internal APIs and filesystems fulfill requests that people phrase in natural language, and tool use bridges the two: Claude emits a structured request, code runs the operation against the system, and the result flows back into the conversation.